Two scripts at an esports league both decide on employees' requests for new tools in Claude Enterprise, each with its own credential. The developer wants to know which script did what, without adding logging to either.

The Activity Feed holds the answer. When an Enterprise Admin API key with the write scope for connector requests approves or denies a request, or sets or removes a block (which bars a connector from requests), the feed records the write in that key's organization. The key appears as an `api_actor`, which tells the two scripts apart. A write that changes nothing records no activity, and reads record none either.

Reading the feed takes a key with `read:compliance_activities` or `read:org_audit`. The writes go through the Connectors API, a Claude Enterprise beta that requires `anthropic-beta: ce-connectors-2026-09-16` and isn't available with HIPAA readiness enabled.